**Q: Does the propose-detectors step in the anthropics/healthcare fraud-detection skill only ever suggest new detector scripts?**

No, it produces two kinds of proposal. The first is a deterministic detector, a `scripts/dNN-*.js` stub for a pattern that can be written as a SQL join plus a threshold against a citable reference table. The second is an adjudicate-time check, a markdown file for a pattern that needs judgment but recurs often enough to be worth codifying. Both kinds come out of the same step, which runs after a sweep to find patterns that the skill's 22 existing detectors (D1-D22) miss, and both are reported in `proposed-detectors.md`.